**Annotated script: what a queue check can and cannot tell you**

This Python SDK script reads the work queue statistics of a self-hosted environment in Claude Managed Agents (beta). Run it from operations tooling with your organization API key. Keep `ANTHROPIC_API_KEY` off the worker host, where agent tool calls would be exposed to it.

```python
import os

import anthropic

client = anthropic.Anthropic()

stats = client.beta.environments.work.stats(os.environ["ANTHROPIC_ENVIRONMENT_ID"])
print(f"depth={stats.depth} workers_polling={stats.workers_polling}")
```

**`depth`** counts items waiting to be claimed. When no worker claims work, a session does not fail. It keeps waiting, so read these two numbers whenever a session remains queued. C# and Go name them `Depth` and `WorkersPolling`.

**`workers_polling`** counts workers that polled in the last 30 seconds. If it never rises above 0, go through whichever cases fit:

- For a worker that uses an environment key, verify that its host has both `ANTHROPIC_ENVIRONMENT_KEY` and `ANTHROPIC_ENVIRONMENT_ID` set.
- For a worker you wrote, verify that its polls carry the `Anthropic-Worker-ID` header. Workers that omit it are left out of the count.

**Outside the script's view** are the reasons for memory store failures. Each kind surfaces in its own place:

- A failed mount goes to the worker's log, with no error event on the session.
- A failed sync is also logged by the worker and is not reported to the session.
- A refused write to a read-only store comes back to the agent as a tool error.

For the first two kinds, read the worker's log.